A greenhouse monitoring agent calls tools to read sensors and open vents. It crashes now and then because its loop assumes that every response from Claude Sonnet 5.6 begins with reasoning, as the first one in testing did.

That assumption fails under adaptive thinking, which starts over for every request. In a tool loop, Claude can think before the first tool call, after any tool result, or not at all. Reasoning on one step says nothing about whether the next step will have any, so a humidity reading may get none and a conflicting pair of sensor results may get some.

The application has to handle responses with thinking blocks and responses without them. In the Python SDK, it checks each block's type instead of its position:

```python
for block in response.content:
    if block.type == "text":
        print(block.text)
```